**Making trade-offs readable at a glance**

Variant B of a Claude application scores higher than variant A. Whether B is worth adopting may depend on how much more it costs and how much longer it takes, and a reader should not have to guess at either. The eval report avoids the guesswork by showing, for each variant, quality next to cost and latency, starting with the absolute values. This is the practice of reporting perf, short for performance metrics, alongside quality.